**Q: I'm porting from TypeScript, where `setMessagesParams()` drops the current turn. Editing `runner.Params` in Go does the same thing, right?**

It does not. Among the beta tool runners in Anthropic's SDKs for the Claude API, Go is different here. A tool runner executes the tools Claude requests and, by default, adds the assistant message and tool results to the history. In TypeScript, calling `setMessagesParams()` inside the loop makes the runner skip that step. The Go runner performs the append unconditionally on every turn, and editing `runner.Params` has no effect on it.

An assignment such as `runner.Params.MaxTokens = 2048` therefore changes the next API request while the current turn still lands in the history. Ported code that relied on a parameter change to discard a response needs another look.